`organization_id` is an optional string query parameter of the Claude API's Get Connector endpoint (`GET /v1/organizations/connectors/{connector_id}`). For a `read:compliance_org_data` or `read:org_audit` key created for all of a parent organization's linked organizations, it names a child organization of that parent to read instead of the organization the key was created in. Any other key may pass only its own organization's ID, and naming another organization returns a 404. Get Connector is in the beta Connectors API, available to Claude Enterprise organizations only, not to Claude Platform (Claude Console) organizations or those with HIPAA readiness enabled.